A contractor has edited one of the tools that lets an agent type and click on a Mac, and he wants to fire it himself to see whether it works before involving Claude.

The tool panel in Anthropic's computer-use-best-practices quickstart (claude-quickstarts repository) is a single page for exercising tools by hand, without the model in the loop:

```bash
python -m uvicorn dev_ui.tool_panel.server:app --reload
# open http://127.0.0.1:8000
```

Every tool gets a form that is auto-generated from its `input_schema`, the JSON schema describing its inputs. He fills in the fields, sets a countdown delay and hits Run. The delay exists so he has time to switch focus to the target window before the action fires. Afterward, the result pane shows the JSON the tool returned, plus any screenshot inline.